**Timeline: a Managed Agents stream breaks while a report tool is running**

An illustrative Python service uses Anthropic's reference custom tool loop for Claude Managed Agents (Python 3.11 or later, `anthropic` 2.19.0 or later, `sessions = AsyncAnthropic(max_retries=10).beta.sessions`). A custom tool, one that the client executes itself, is building a report.

1. **An error event arrives in the stream.** Python sees an `APIError` whose status is 200. The connection handler re-raises only statuses 400 to 499, excluding 408, 409 and 429, so it prints `Stream failed, reconnecting` and waits 1 second.
2. **The first reconnect fails with a 503.** The loop waits another second and tries again. It keeps no attempt counter: 408, 409, 429, any 5xx and an `APIError` lacking `status_code` (counted as 500) are retried indefinitely, on top of the SDK's own `max_retries=10`.
3. **The report finishes and its result cannot be sent.** The send repeats every 10 seconds, likewise without limit.
4. **A connection succeeds.** The stream is opened before the history is listed, so no event falls between the two:

```python
async with await sessions.events.stream(session.id) as stream:
    if (await sessions.retrieve(session.id)).status == "terminated":
        break
    seen.clear()
    calls.clear()
    states.clear()
    done = False
    async for event in sessions.events.list(session.id):
        track(event)
    update_tasks(group)
```

5. **State is rebuilt.** `seen` (processed event IDs), `calls` (tool-use events by ID) and `states` (`allow`, `deny` or `closed`) are emptied and refilled by `track` from the full history. The fourth collection, `tasks`, holds the running asyncio tasks and is left alone.
6. **Tasks are reconciled once.** `update_tasks` follows the whole replay, so calls that the history already closed trigger neither a prompt nor a second run.

A process death is different from a dropped stream: a tool that was running then runs again, so tools must be safe to repeat.